# Reference: provider names in Claude Code's `allowedProviders`

`allowedProviders` is a managed setting, requiring Claude Code v2.1.285 or later, that holds an array of strings naming the services a machine may use to reach Claude. Nine values exist.

| Value | Service |
| :- | :- |
| `"anthropic"` | Anthropic API on Anthropic's own host |
| `"bedrock"` | Amazon Bedrock |
| `"vertex"` | Google Cloud's Agent Platform, formerly Vertex AI |
| `"foundry"` | Microsoft Foundry |
| `"anthropicAws"` | Claude Platform on AWS |
| `"anthropicGoogleCloud"` | Claude Models on Google Cloud (Anthropic managed) |
| `"mantle"` | Amazon Bedrock Mantle endpoint |
| `"customEndpoint"` | Anthropic API or a cloud provider's API sent to another host |
| `"gateway"` | Cloud gateway sign-in |

A cloud provider's value covers that provider's own service, and its regional, FIPS, and private endpoints are part of that.

Three values deserve a closer look.

`"anthropic"` admits all three ways of authenticating to Anthropic's host: a claude.ai sign-in, a Console sign-in, and an API key. Administrators who also want to restrict the sign-in pair it with `forceLoginMethod` or `forceLoginOrgUUID`.

`"mantle"` is separate from `"bedrock"`. A session running Mantle alongside the Invoke API is using two providers, so both names have to be on the list for it.

`"customEndpoint"` applies when traffic goes to a different host, for instance an LLM gateway named in `ANTHROPIC_BASE_URL` or in a provider's endpoint variable like `ANTHROPIC_BEDROCK_BASE_URL`. Listing it doesn't open the machine to every host. Claude Code admits the session only when its value exactly equals the one pinned in a managed `env` block.